**A retry is a new request with a new id**

Mei is writing an MCP (Model Context Protocol) client for a video editing suite. When a server asks which project folder to use, her code copies the original message, adds the user's answer and sends it again with the same identifier, reasoning that it is one conversation.

Multi Round-Trip Requests in the MCP 2026-07-28 specification treats it differently. The server's `InputRequiredResult`, its signal that more input is needed, terminates the initial request. The retry is an independent request, so its JSON-RPC `id` MUST differ from the `id` of the initial one.

If Mei's first `tools/call` uses id 1, the `InputRequiredResult` comes back with id 1. Her retry then uses another value such as id 2, carries `inputResponses` and any `requestState` the server supplied, and receives its result under id 2. The same rule applies to `prompts/get` and `resources/read`.